Before every follow-up, Oleg copies the address of his Claude Code session from the browser and carefully trims it down to what looks like an identifier. He is a site reliability engineer at a video hosting company, and the trimming is unnecessary.

His sessions run on a Claude Code self-hosted environment, a public beta on Team and Enterprise plans that executes cloud sessions on the organization's own hosts. The CLI command that posts one message to a running session looks like this:

```bash
claude -p "your message" --cloud <session-id>
```

In place of `<session-id>`, the command accepts three forms: a bare ID of the form `session_...`, a bare ID of the form `cse_...`, or the session's claude.ai/code URL. Oleg can pass the whole URL as he copied it, from any machine where he has run `claude auth login`.